**The review gets built during the meeting**

Luis leads a security-hardware sales team. He has a phone alarm reminding him to run the deal review on Monday mornings, yet he often starts it while the team is already seated.

A scheduled task in Claude Cowork has the review waiting beforehand. Luis types `/schedule` in the prompt, or opens **Scheduled** in the Cowork sidebar. His prompt:

```
/schedule Every Monday at 8am, run /pipeline-review against the current Salesforce pipeline and write the scored sheet and review doc to a new folder under Pipeline named for the week.
```

`/pipeline-review` is the Sales plugin skill that he customized. The task shows as active for every Monday at 8:00 AM, and it scores the pipeline and writes both files to a weekly folder.